# Metric definitions for a dashboard that tracks Claude web search

Each panel below is computed from Claude Messages API response bodies for requests that include the web search tool.

**Searches per response.** Read `usage.server_tool_use.web_search_requests`. In a sample direct search that finished with `stop_reason: "end_turn"`, the usage object was:

```json
{"input_tokens": 6039, "output_tokens": 931, "server_tool_use": {"web_search_requests": 1}}
```

**Most frequent queries.** Collect `input.query` from every `server_tool_use` block named `web_search`. The value is the search string that was issued, for example `claude shannon birth date`.

**Searches per code execution call.** This panel applies to dynamic filtering, in which Claude writes and runs code that filters results before they enter the context window. The feature needs `web_search_20260209` or later and a Claude 4.6 or later model or Claude Mythos Preview; Microsoft Foundry and Claude Models on Google Cloud (Google managed) offer only the basic tool without it. Group by the `caller` field, which each nested `server_tool_use` and `web_search_tool_result` pair carries to identify the code execution call behind it. These responses contain the code execution tool's result blocks as well, so filter by block type.

**Failures by code.** Plot one series for each of the six `error_code` values: `too_many_requests` (rate limit exceeded), `invalid_tool_input` (invalid search query parameter), `max_uses_exceeded` (too many web search tool uses), `query_too_long`, `request_too_large` and `unavailable` (internal error). Keep the two size-related series separate. A rise in `query_too_long` points to queries over the maximum length, whereas `request_too_large` concerns the search request and typically follows from a long domain filter list.